**Claude Code's apt, dnf, and apk repositories**

The Claude Code package repositories cover three Linux package managers: apt for Debian and Ubuntu, dnf for Fedora and RHEL, and apk for Alpine Linux. Every one of them is signed with the Claude Code release signing key, and that key should be verified before it is trusted. Two channels exist per repository. `stable` serves a version that is typically about one week old, skips releases with major regressions, and fits most users. `latest` delivers each release as soon as it ships.